Raising `CLAUDE_STREAM_IDLE_TIMEOUT_MS` in Claude Code v2.1.257 or later also lengthens the default time a subagent can go without a stream event before it counts as stalled. As long as the stream watchdog is enabled, that allowance is the idle timeout plus 5 minutes: `600000` milliseconds at the idle timeout's default of `300000`. Disabling the stream watchdog fixes the default at `600000`, the value that versions before v2.1.257 always used. To choose the allowance yourself in the Python Agent SDK, set `CLAUDE_ASYNC_AGENT_STALL_TIMEOUT_MS`.

```python
from claude_agent_sdk import ClaudeAgentOptions

options = ClaudeAgentOptions(env={"CLAUDE_ASYNC_AGENT_STALL_TIMEOUT_MS": "120000"})
```